An organization on Claude Platform (Claude Console) cannot list Connector Request Blocks, the objects that stop members from asking for a directory connector in claude.ai, and neither can an organization with HIPAA readiness enabled. The endpoint for listing them belongs to the Connectors API, a beta that is restricted to Claude Enterprise organizations and unavailable in both of those cases.